`customId()` is the Anthropic Java SDK accessor that tells which request a Claude Message Batches API result belongs to. It returns the identifier given to the request when the batch was built. Results arrive in any order, so this value is the key for matching, and position must never be used.

```java
results.stream().forEach(response -> {
    String id = response.customId();
    response.result().succeeded().ifPresent(ok -> System.out.println(id + ": succeeded"));
});
```

Here `results` is the stream returned by `client.messages().batches().resultsStreaming(batch.id())`.